A plant manager at a machining shop has a thorough internal write-up of a quality failure, and the customer is waiting for a report. She wonders whether she can have Claude tidy the file and pass it along as one document.

The root-cause-capa skill in Anthropic's Claude for Manufacturing plugin, kept in the anthropics/claude-plugins-official GitHub repository, addresses this in a reference file named `redaction.md`. The file covers turning an internal 8D (the plant's structured problem-solving report) into a customer-facing pack. It treats the two as different documents and says the difference between them has to be "visible and approved", never applied quietly. In practice, the skill has every change between the internal and customer versions shown with its reason, and the plant's quality owner reviews and approves those changes before anything customer-facing leaves.